**How granted and withdrawn consents are logged**

A user's consent can be tied to one specific entity; consumer health consent for an MCP (Model Context Protocol) server is one example. When the user grants it, the Claude Compliance API activity feed at `GET /v1/compliance/activities` logs the event as `user_consent_recorded`. If the user later takes back that earlier consent, the entry is named `user_consent_revoked`.

```
GET /v1/compliance/activities?activity_types[]=user_consent_recorded&activity_types[]=user_consent_revoked
```